**Claude Code Projects on Team and Enterprise plans**

On Team and Enterprise plans, Claude Code Projects (public beta) must be turned on for the organization. A **New project** button on the **Projects** page in claude.ai chat or Cowork isn't a sign that they are, because that button also creates classic projects, the earlier kind that has no threads. To check, open claude.ai/code/projects/browse in a browser. That page opens on Enterprise **Standard** and **Chat** seats too. If it shows no **New project** button, ask an Owner.